On a bottling line, the shift assistant always holds the ten most recent exchanges word for word and folds anything older into a summary written by the app. It runs on Claude Opus 5.5, and the engineer wants to know what this sliding window costs.

This is rolling keep-last-N client-side compaction. Claude Opus 5.5 has preserved thinking, so the Claude API checks each `thinking` block against the messages before it. Turns retained verbatim after a client-side compaction must lose their `thinking` and `redacted_thinking` blocks, and a rolling scheme pays that price at every compaction, not once.

The strip has an alternative worth measuring against it. With the `drop_block` setting, a mismatch loses the reasoning after the edit point and the request is still served, whereas `error` fails the request. Run the same conversations both ways and compare the results before choosing.